**Whether local files leave the machine during a cloud review**

Nothing is uploaded from a developer's machine when Claude Code reviews a pull request in the cloud. A branch review is different: the repository state gets bundled and sent to a cloud sandbox. The rules for uploading a local repository to a cloud session govern that bundle, including its size limits, the checkout requirements, and the treatment of uncommitted changes in files whose names look like credentials or keys (`.env` and `*.tfvars`, for example). Both paths belong to ultrareview, the research preview started by `/code-review ultra`.